Ruben owns a dog-grooming business and found a referral-program add-on while browsing the Claude marketplace. Because it appears on Claude's site, he assumes Anthropic has checked that everything in it works. His bookkeeper asks him to confirm that before he connects an account.

The marketplace page for the GrowSurf plugin answers this directly, and the answer is no. It says: "Only use plugins from developers you trust. Anthropic does not control which tools developers make available and cannot verify that they will work as intended or that they won't change." The tools Ruben sees listed, such as `growsurf_bulk_delete_participants` and `growsurf_email_participant`, are made available by the developer and could change. Following the warning, Ruben decides whether he trusts the plugin's developer before adding GrowSurf to Claude.